Wei builds internal tools for a logistics company. His Claude Code plugin lives in the shared repository's `.claude/skills/` and declares two MCP servers: one packaged as `tracking.mcpb`, and one described in a configuration file elsewhere in the repository. Teammates trust the folder and get the plugin, but neither server appears.

For a project-scope plugin, meaning one checked into a repository, Claude Code skips MCP servers declared as an MCP bundle, which is a `.mcpb` or `.dxt` file. It also skips servers declared from a file outside the plugin directory. Wei's plugin hits both rules.

The fix is to declare each server inline or in a `.mcp.json` inside the plugin directory:

```text
.claude/skills/shipping/
  .claude-plugin/plugin.json
  .mcp.json
```

Servers declared that way still go through the same per-server approval as a project `.mcp.json`.